`anthropic-sdk-go`, located at github.com/anthropics/anthropic-sdk-go, holds Anthropic's official Go SDK for the Claude API. It was released on December 17, 2024, with alpha status. Later stages came in 2025: the Go SDK moved from alpha to beta on March 31, 2025, and reached its first stable release on May 22, 2025.